"Self-hosted" can describe either a server or a sandbox in Claude Managed Agents, and the two are not the same. The distinction matters when choosing whether the agent may continue during tool calls. A self-hosted Claude Managed Agents server is one of three platform or model situations in which that behavior should remain off; Amazon Bedrock and a model without support for it are the other two. In each of them, create sessions without enabling `async_tools`, the field for async tools.